**What happens to each kind of data when the Claude Compliance API is off**

The Compliance API gives an organization programmatic access to records of its Claude usage. Switching it off does not treat all of those records alike, and the important distinction is between data that is never captured and data that is only unreadable for a while.

The Activity Feed, which holds organization-wide activity events, falls in the first group. New activity goes unrecorded for as long as the Compliance API is off. Events from before the switch are not deleted, and recording resumes from the moment the Compliance API is enabled again.

Local session transcripts, which apply to Claude Enterprise organizations, follow a similar pattern. Transcript content isn't captured during the off period, and capture starts up again only from the point of re-enablement.

For both of these, the loss is permanent. Activity and transcripts that were not captured while the Compliance API was off can't be recovered afterward, so the history keeps a gap that matches the off period.

Access Transparency events belong to the second group. In an organization enrolled in Access Transparency, these events continue to be recorded, although the organization has no way to read them while the Compliance API is off. The Activity Feed returns them once it is back on.

Plugins, connectors, and connector requests are also a matter of read access. With the Compliance API off, a key can't use its `read:compliance_org_data` scope to read them through the Admin API. That ability returns when the Compliance API does.